**Listing the settings that apply in Claude Tag channels and workspaces**

To see the settings that are actually in effect for every Slack channel or workspace in a Claude Tag listing, a caller of Anthropic's beta API asks for inherited values to be resolved. Two behaviors come with that request. A 503 failure is returned when one of the settings levels could not be read, instead of a result resolved against it. A `page` cursor also works only when the follow-up request keeps the parameter at the same value. The parameter is `include_inherited=true`, accepted by both List Slack Channels and List Slack Workspaces.